A code-migration tool shows a checklist of steps for each large job its agent launches. The team currently hard-codes the step list, and it is wrong whenever a job is organized differently.

With Claude Managed Agents (beta), the list can come from the `workflow_run.created` event. In a session whose agent has dynamic workflows turned on, this event arrives on the session's stream when a workflow run is created. It includes `workflow_run_id`, the run's `name` and `description`, and `phases`, which holds the phases declared for the run. In the C# and Go SDKs these fields are `WorkflowRunID`, `Name`, `Description` and `Phases`.

The tool can title the checklist from `name` and draw its rows from `phases`. A status event follows creation, but after an interrupt it might not come, so the checklist should render without waiting for one.